Luca is building an iPhone app and wants Claude to launch it and test the screens. He assumes that he must let Claude take over his display, and he would rather not enable that.

He doesn't have to. When the task is running or testing an iOS app, the Code tab in Claude Desktop opens a dedicated **iOS Simulator pane**, where Luca can watch Claude run and test the app. The pane doesn't rely on screen control.

It is therefore independent of computer use, the separate feature that lets Claude open apps and operate the desktop. Luca can leave computer use off and the iOS Simulator pane still works. For iOS testing, Desktop picks this pane instead of controlling the screen.